**Building internal tools outside the engineering queue: the Jamf case**

An internal dashboard often begins as an engineering ticket. Anthropic's customer story on Jamf, which manages and secures Apple devices, documents two dashboards that were made with Claude without taking that route.

The first is an interactive department scorecard created by Jamf's AI program team. Claude was used to process data from four places (Okta, the company's learning management system, usage reports, and Jira) into one self-contained HTML dashboard. Engineering development was estimated at two to four weeks; the team finished in roughly eight hours. As of the case study, the leaders of all 16 departments looked at it every week. Three decisions are credited to it. A department was found to have low access despite strong training completion, a training gap came to light and prompted a gamification initiative, and licenses were redistributed to employees who needed them.

The second came from Jamf's Facilities Director, who worked on her own with no technical assistance. Her dashboard revealed office patterns at each company location and gave context for data-driven facilities decisions. The case study calls it the kind of one-off analytical tool that would never have cleared an engineering backlog. "Bespoke dashboard building for a specific question was impossible before," noted Melissa Dunham, Jamf's Senior Director of Information Technology.

Claude Cowork supports this kind of building at Jamf. It has been enabled on every one of the company's Claude Enterprise licenses since early 2026, and it gives non-technical employees a way to make interactive, reusable tools without engineering involvement.